**Seeing the settings that actually apply in a Slack workspace**

The values stored on a Slack workspace can differ from the Claude Tag settings in effect there, because the organization's Slack defaults also count. To get the settings that apply, with each member of `sources` naming the level behind a value, add one query parameter to the beta Claude API call Get Slack Workspace:

```
GET /v1/organizations/claude_tag/slack_workspaces/{id}?include_inherited=true
```

Callers should expect a possible HTTP 503 in this mode. The endpoint returns that failure when a settings level could not be read, instead of resolving against it. The parameter that turns this on is `include_inherited`.